A youth football coach has an agent tidying his email while he is at practice. He worries it might delete a thread or send a message to the wrong group of parents without his seeing it.

Claude Duet, Anthropic's agent that works while a user is away, is designed to stop before important actions such as sending a potentially sensitive message, paying for something or deleting anything. At that point it shows the coach the action, the destination and the content, including every recipient. Then it waits for his approval.

The prompt he answers is called the approval card, and it sits outside the model. Because of that placement, nothing the agent reads can answer the card, so text in an incoming email cannot approve the action in his place.